`autoModeEnabled` is an administrator setting for Claude Desktop on third-party (3P), the deployment mode with an organization-configured inference provider. When it is set to `true`, a task in the Claude tab offers the **Auto** mode, which needs a model that supports it. A new task then starts in the mode that the user last picked on the device, or in **Manual** if the user hasn't picked one. Scheduled tasks have their own permission mode.